**Where a Zoom Video SDK for Web beginner should start**

Someone new to the Zoom Video SDK for Web is advised to study the architecture pattern before writing code. Joining a session comes next, with the JWT (a token signed on the server side) and the join code. Event listeners follow, and only then video. Any remaining problems are handled last, through a quick diagnostic checklist and error code tables. The partner-built Zoom plugin's video-sdk/web skill recommends this five-step order under the heading Quick Start Path.